**`async_tools` coverage and the models it requires**

`async_tools`, set when a Claude Managed Agents (beta) session is created, lets agents keep working while tool calls run. Its effect extends to three kinds of thread: the primary thread, subagents, and the threads of workflow runs. The model requirement is equally broad. The agent configured for the session needs a model that supports async tools, and so does each predefined agent that it lists for use as a subagent or in a workflow.